# How to read a failed start of a Claude Code self-hosted runner

Self-hosted runners are the processes that run Claude Code cloud sessions inside your own network, in self-hosted environments (public beta, Team and Enterprise plans). When a runner can't start, it prints one line that gives the reason and then exits. Follow these steps to find and interpret that line.

1. **Collect the output.** Look in the runner's standard output and standard error, in your platform's container logs, or in the file you set with `--log-file`. Most log lines open with a timestamp and `[self-hosted-runner]`.

2. **Search for `[runner:fatal]`.** Most causes produce a line with this marker. A runner started with the Anthropic git proxy and a capacity above one prints this, shown without the prefix:

   ```text
   [runner:fatal] --use-anthropic-git-proxy requires --capacity 1 (the proxy URL is per-session and linked worktrees share origin). Omit --use-anthropic-git-proxy or set --capacity 1.
   ```

   The message names both fixes: drop the proxy flag, or lower the capacity to one.

3. **Search for a line that begins with `error:`.** Some causes use this form instead, including flags the runner can't parse, an environment secret it can't read, and a base directory it can't create or write to. The following line points to `--help`. Because the runner prints an `error:` line before it opens the log file, check the terminal or the container logs for it.

4. **If neither line is there, look outside the runner.** A runner that the host kills prints no `[runner:fatal]` line and no `error:` line. Check whether the host or your orchestrator stopped the process, for example because it exceeded a memory limit.